A reader who browses the other Enterprise Frontier Safeguards (EFS) documentation pages finds descriptions of the Claude Console. For a customer running Claude on Google Cloud's Agent Platform, where EFS is in beta, details on storage, keys, Transcripts, and Safety Cases therefore have to be requested elsewhere. The party to ask about all four subjects is the customer's Anthropic account team.